**`--ingest-only`**

`--ingest-only` is a flag of `fetch-reference.js`, the script that loads reference tables into DuckDB for the fraud-detection skill in Anthropic's anthropics/healthcare repository. With the flag set, the script skips fetching and unzipping. It re-runs the preprocess and ingest steps over files that are already cached. The intended moment to use it is after a `read_csv` option or a column spec has changed.